`Voice connection failed` is the Claude Code voice dictation message for a recording that never reached the transcription service because the connection failed. Check your network, then try again. A recording that captures no audio gets a different message, `No audio detected from microphone`. Before v2.1.200, a silent microphone could be reported as a connection failure, which pointed to the network when the real fault was the input device.